**Seeing the dreams in a workspace**

A developer who wants to see which memory-reorganizing jobs exist in a workspace can ask the Claude API for a list of them. These asynchronous jobs are called dreams, and the most recent ones appear at the top, since the listing runs from newest to oldest. The beta Dreams API provides it through the List Dreams operation:

```
GET /v1/dreams
```